**Can a nightly job keep reusing one container ID for a whole quarter while Claude calls my tools from code?**

Not for that long. Programmatic tool calling on the Claude API (which needs the code execution tool at `code_execution_20260120` or later) has no separate container type. It runs in the code execution tool's containers and follows their lifecycle, so a container expires 30 days after it was created.

The gap between nightly runs is not the problem. After about 5 minutes of inactivity the container is checkpointed, and a request that carries its ID inside the 30-day window restores it. Your job can therefore pick up the same container each night for up to 30 days from creation. Past that point, send a request without an ID, which creates a new container.